**Why an empty credential directory may appear after an srt profile grant**

A deny entry needs an object to sit on. For that reason, when Anthropic Sandbox Runtime (srt) grants sandboxed commands read access to a Windows user profile (alpha support), it creates the most common credential directories empty if they are missing. These denies go in first, ahead of any grant. Sessions also cannot undo the exclusion: granting read on such a location, on its contents, or on any directory above it is not possible. The locations handled this way are srt's protected paths, which hold credentials, keys or tokens.